A vendor of library catalog software wants Claude active in a new Slack channel for cataloguing questions, with two lines of standing guidance. A Claude Tag API lookup shows that the channel isn't set up yet, so no stored settings are at risk.

In Anthropic's Terraform provider, a channel resource does this. Slack's own IDs go in `slack`, while `enabled` and `instructions` go in `settings`. A heredoc holds multi-line text:

```hcl
resource "anthropic_beta_claude_tag_slack_channel" "cataloguing" {
  slack = {
    workspace_id = "T01ABCD2EFG"
    channel_id   = "C0123456789"
  }

  settings = {
    enabled = true

    instructions = <<-EOT
      Answer in the thread of the question.
      Name the catalog record first, then the suggested fix.
    EOT
  }
}
```

Run `terraform apply`. Afterwards, don't point `slack` at another channel: with deletion protection off, that replacement removes the first channel and deletes its sessions and memory irreversibly. The Claude Tag API is a beta for Claude Enterprise organizations only.